**Video subscription error 2 (Zoom Video SDK for Windows)**

If a video subscription returns error 2 in the Zoom Video SDK for Windows, the Zoom plugin's `video-sdk/windows` skill points to when the subscription is made. A participant's video may not be ready yet when that participant joins, which makes `onUserJoin` the wrong place to subscribe. The skill's remedy is to wait for the callback that reports a change in video status and subscribe there. That callback is `onUserVideoStatusChanged`, and the skill's Video Rendering example (`examples/video-rendering.md`) covers it.